# How to prepare a development checkout of the Anthropic SDK for Python

The GitHub repository anthropics/anthropic-sdk-python manages its dependencies with `uv`. Its CONTRIBUTING.md gives the reason: `uv` automatically provisions a Python environment with the Python version the project expects. These steps take a checkout from setup to a tested, formatted state.

**1. Create the environment.** Run the bootstrap script:

```sh
$ ./scripts/bootstrap
```

If you prefer, install `uv` manually and then sync the dependencies:

```sh
$ uv sync --all-extras
```

**2. Choose how to run scripts.** One way is to put the `uv run` prefix on each command, as in `uv run python script.py`. The other is to activate the virtual environment yourself, after which the prefix can be left off:

```sh
$ source .venv/bin/activate
$ python script.py
```

**3. Start the mock server and run the tests.** Most of the SDK's tests require a mock server set up against the OpenAPI spec. The contributing guide points to steady (github.com/dgellow/steady) for this job. Start the server, then run the tests:

```sh
$ ./scripts/mock
```

```sh
$ ./scripts/test
```

**4. Check the style.** Both linting and formatting in this repository are done by ruff, through two scripts. The first one lints. The second formats the code and automatically fixes all ruff issues.

```sh
$ ./scripts/lint
$ ./scripts/format
```